Monthly tuning is the tech lead's recurring task for Claude's pull request review setup. Once a month, the tech lead rates findings so that the reviewer improves, and caps the volume of Nits, the lower-severity findings, in `REVIEW.md`, the review policy file at the repo root. Generated paths are excluded from review, as is anything that CI already enforces.